**Naming and formatting a TRES Finance export**

Polling finds a TRES Finance report by matching its name, so each export needs a unique, descriptive label such as `"Transaction Ledger Q1 2025"`; that label goes in `exportName`. The file type goes in `outputFormat`, set to `"XLSX"` when the user wants a spreadsheet and `"CSV"` when the data will be analyzed downstream. The catalog's UPPER_CASE code goes in `exportFormat`, and `currency` stays `"usd"` unless the user names another. These four are the parameters that tres-report-create, a Claude Code skill from TRES Finance, says to always include.